**My loop only handles tools I wrote**

*My dispatcher skips any tool name it doesn't recognize. After enabling async tools on the Claude Messages API, I get `` `tool_use` ids were found without `tool_result` blocks immediately after ``. All my own tools were answered.*

Check whether Claude's response has a call named `wait` that your dispatcher skipped. The wait tool belongs to async tools, and a call to it needs a `tool_result` like any other call. The message right after Claude's response must answer every call of that response.

Order matters as well. The same 400 appears when a result is present but other content, such as text, sits ahead of it, so put all the results first. Give a wait call one final result, because only custom tool calls can have `status: "running"`.